Citations, the Anthropic API feature that links Claude's answers to passages in source documents, was announced on June 23, 2025 with three example use cases. Document summarization produces concise summaries of long documents, like case files, with each key point linked to its original source. Complex Q&A answers queries across a large corpus, like financial statements, tracing each response element to specific sections. Customer support systems reference multiple product manuals, FAQs and support tickets while citing the exact source of information.